**Validation best practices in command-development**

The command-development skill, part of the plugin-dev plugin in anthropics/claude-plugins-official, lists four best practices for validation in Claude Code slash commands. They are to validate early in the command, provide helpful error messages, suggest corrective actions and handle edge cases gracefully. The list follows the skill's four example patterns, which cover argument validation, file existence checks, plugin resource validation and error handling.